**How to propose an MCP Working Group under SEP-1302**

These steps follow SEP-1302, the Final, Standards Track proposal created on 2025-08-05 that formalized Working Groups in Model Context Protocol (MCP) governance. It is a historical record of the accepted design and does not reflect later changes.

1. **Name the Facilitator or Facilitators.** A Facilitator shepherds the group or speaks for it. The role is informal, and anyone can self-nominate, so you can put your own name down. Doing so does not give you a maintainership role across the MCP organization.
2. **List a Maintainer if you have one.** A Maintainer is an official representative from the MCP steering group. This field is optional, because a group is not required to have one. Together, the Facilitators and any Maintainers are responsible for organizing the group so that it meets expectations.
3. **Explain the interest or use cases.** Ideally these come from an Interest Group, the discussion-oriented kind of MCP group, but any origin is acceptable.
4. **State the first Issue, PR or SEP** (proposal) that the group intends to procure.
5. **Submit the template** with these four items in the #wg-ig-group-creation Discord channel.
6. **Wait for review and a vote.** A community moderator reviews the request and calls a vote in #community-moderators, which is a private Discord channel. The group is approved if a majority of members vote in favor over a 72-hour period.

Approval is not permanent. The decision can be reversed at any time, for example once more input comes in, and core and lead maintainers hold a veto.